**Why does my allowed domain work in one Slack channel and nowhere else?**

*New admin here! I put a domain in a Claude Tag bundle and it works great in one channel, but Claude can't reach the same host from another channel or when I DM it. What am I missing?*

A domain entry only takes effect where its bundle applies. Look at the bundle's **Where it applies** list. For the entry to work in a given channel, that list has to contain one of four things: the channel itself, the channel's workspace, a channel group that matches the channel, or **Slack**. Your second channel probably isn't covered by any of them. The DM is a separate matter: a bundle added to a channel doesn't apply in DMs, so retry from a channel.